**I registered `http://localhost:6276/oauth/callback` with my IdP. That's the same thing as 127.0.0.1, so the MCP Inspector CLI should be happy, right?**

Not to the authorization server. Both addresses do reach the same listener on your machine, but redirect URIs have to match the registration exactly, and `http://localhost:6276/...` and `http://127.0.0.1:6276/...` count as two different URIs. The default callback for the MCP Inspector CLI and TUI uses the numeric form, so your registration doesn't match it. Either register `http://127.0.0.1:6276/oauth/callback`, or make the Inspector use the URI you registered:

```
--callback-url http://localhost:6276/oauth/callback
```

`localhost` is an accepted loopback host for the callback.